The Makebox Ghl connector ships with the Workflow Builder for GoHighLevel plugin in the Claude marketplace and connects to mcp.makebox.ai. According to the plugin's listing, users get every MakeBox tool for GoHighLevel and not only the ones for workflows. The listing puts the total at more than 700 actions, covering contacts, conversations, calendars, deals, invoices, emails, social posts, AI agents and more.